# Code review checklist for Zoom OAuth token handling

Each item below reflects advice from the authentication-flows guide in the rest-api skill of the partner-built Zoom plugin, in Anthropic's knowledge-work-plugins GitHub repository.

**Does the app ask for more scopes than it uses?** Scopes are the named permissions an app requests. The guide recommends requesting only those that are needed, since fewer scopes bring less user friction and faster app approval.

**Are tokens stored safely?** They should be encrypted at rest, and web apps should use httpOnly secure cookies:

```javascript
const encrypted = encrypt(accessToken, process.env.ENCRYPTION_KEY);
await db.tokens.upsert({ userId, encrypted, expiresAt });

res.cookie('zoom_session', sessionId, {
  httpOnly: true, secure: true, sameSite: 'strict', maxAge: 3600000
});
```

Flag any code that writes a token to localStorage, which the guide calls insecure, or that logs a token, which leaks credentials.

**Is the refresh request formed correctly?** Renewing a User OAuth access token is a POST to `https://zoom.us/oauth/token`. It needs an `Authorization: Basic` header with base64-encoded `CLIENT_ID:CLIENT_SECRET`, the header `Content-Type: application/x-www-form-urlencoded`, and the body `grant_type=refresh_token&refresh_token=REFRESH_TOKEN`.

**What happens when the refresh fails?** Zoom's `invalid_grant` error comes from an authorization code or refresh token that is expired or already used, and the remedy is to restart the OAuth flow or re-authenticate. The guide's example catches the error and redirects the user:

```javascript
try {
  const token = await refreshAccessToken(refreshToken);
} catch (error) {
  if (error.response?.data?.error === 'invalid_grant') {
    // Refresh token revoked or expired — re-authenticate
    redirectToOAuthFlow();
  }
}
```